Telling a medication ordered for home apart from one given during a hospital stay is necessary to answer "was aspirin prescribed at discharge?" Likewise, "what was the most recent glucose before the procedure?" can be answered only by someone who knows exactly when the procedure started and locates a lab value from before that time. Anthropic uses both questions, in "How Carta Healthcare gets AI to reason like a clinical abstractor," to show that the questions of clinical registry abstraction go beyond simple database lookups.